Create External Key is a beta endpoint of the Claude API, `POST /v1/organizations/external_keys`, that creates a CMEK external key config owned by the caller's organization. It can be reached through three hosts: `api.anthropic.com`, Claude Platform on AWS at `aws-external-anthropic.$AWS_REGION.api.aws`, and Google Cloud (Anthropic managed) at `claude.googleapis.com`. Anthropic's curl examples send this identical JSON body to all three and change only the URL and the authentication and workspace headers:

```json
{
  "provider_config": {
    "kms_arn": "arn:aws:kms:us-east-1:111122223333:key/abcd1234-5678-90ab-cdef-000011112222",
    "type": "aws"
  },
  "user_profile_id": "uprof_01SDCCSbTxrXDpWc1phhtcfK"
}
```